**Events and snapshots for organization membership**

Two kinds of signal in the Claude Compliance API show organization membership changing. Events come from the Activity Feed, where the types to watch are `org_parent_join_proposal_created`, `org_join_proposal_decided`, `org_deletion_requested`, and `org_deleted_via_bulk`. Snapshots come from fetching the complete organization list on a schedule, passing each `next_page` token back as `page` until no pages remain on that run. The endpoint for those snapshots is `/v1/compliance/organizations`.